**Runbook: monitoring code execution usage in a Claude batch pipeline**

This runbook covers a pipeline that submits data-cleaning jobs through the Messages Batches API with the code execution tool, which lets Claude run Bash commands and edit files in a sandboxed container. The requests contain neither `web_search_20260209` nor `web_fetch_20260209` (nor a later version), so execution time is billed separately from tokens.

**Baseline.** The Messages Batches API accepts the tool. A code execution call costs the same in a batch as in a regular Messages API request, so a cost estimate for those calls carries over from interactive testing unchanged.

**What to record.** A Messages API response reports code execution usage inside `usage`, next to the token counts. Log three values per job:

- `usage.input_tokens`
- `usage.output_tokens`
- `usage.server_tool_use.code_execution_requests`

For example, `"server_tool_use": {"code_execution_requests": 1}` shows one code execution request.

**Alert: execution time is higher than script runtimes suggest.** Check these two causes in order.

1. *Short jobs.* Execution time has a floor of 5 minutes. A script that needs a few seconds still counts for the full minimum, so adding up measured runtimes underestimates the total.
2. *Attached files.* When a request includes files, they are preloaded onto the container, and execution time is billed even if Claude never calls the tool. Jobs that Claude answered in plain text can therefore contribute to the bill.

**Action.** For the second cause, review which jobs attach files while offering the tool, and remove files from requests whose task does not need them.